`"networking": {"type": "limited"}`, with nothing else inside it, leaves a Claude Managed Agents (beta) cloud sandbox with zero allowed hosts. Resources attached to the session are unaffected: files, memory stores and GitHub repositories stay available. If the sandbox sends a request on port 80 or 443 and it is refused because the host is not allowed, the reply is a 403 that states which host was blocked.